Prompt caching on the Claude API has a structural condition: the message prefix must be structured identically between requests for caching to work. The Claude Cookbook's session memory compaction recipe (January 2026, Python) meets it by converting the content of every message to list format, a list holding a text block, whether the content arrived as a plain string or as a list already.

```python
content = msg["content"]
text = content if isinstance(content, str) else content[0]["text"]
content_block = {"type": "text", "text": text}
cached_messages.append({"role": msg["role"], "content": [content_block]})
```